`evaluation/run_eval.py` is the script that runs the evaluation for the content moderation cookbook in the anthropics/claude-cookbooks GitHub repository. Before running it, install the `anthropic` and `python-dotenv` packages. The script is launched from the `capabilities/content_moderation/` directory, and it needs an `ANTHROPIC_API_KEY`.

```bash
pip install anthropic python-dotenv
# from capabilities/content_moderation/ (needs ANTHROPIC_API_KEY):
python evaluation/run_eval.py
```